A quality assurance lead wants to know which kinds of testing work gain most from an AI coding tool, since her group handles everything from service endpoints to screens. Anthropic's case study on Medgate, a telemedicine provider, breaks down the testing results of its three-month Claude Code pilot. Writing test cases became 80% faster. API testing improved by 50%, UI testing by 30%, and refactoring tests by 70%. The largest reported gain was therefore in writing test cases and the smallest in UI testing. The case study says this ensured that test coverage met medical device standards while significantly reducing manual effort. It also reports that refactoring cycles that once took days now complete in hours.